The developer of a public library's book-finder bot has started writing her own Python classes to represent catalog hits, tool calls and tool replies before sending them to `claude-opus-5-6`.

The Anthropic Python SDK already ships typed helpers for these Messages API blocks in `anthropic.types`. `SearchResultBlockParam` builds a `search_result` block (citable content with a source and title), `TextBlockParam` builds text, `ToolUseBlockParam` builds the assistant's tool call, and `ToolResultBlockParam` builds the reply to it:

```python
from anthropic.types import (
    SearchResultBlockParam,
    TextBlockParam,
    ToolResultBlockParam,
    ToolUseBlockParam,
)

call = ToolUseBlockParam(
    type="tool_use",
    id="toolu_01A09q90qw90lq917835lq9",
    name="search_catalog",
    input={"query": "beginner astronomy"},
)

reply = ToolResultBlockParam(
    type="tool_result",
    tool_use_id="toolu_01A09q90qw90lq917835lq9",
    content=[
        SearchResultBlockParam(
            type="search_result",
            source="https://example.com/catalog/4411",
            title="Backyard Stargazing",
            content=[TextBlockParam(type="text", text="Two copies are on shelf 520.")],
            citations={"enabled": True},
        )
    ],
)
```

`call` belongs in an assistant message's `content` and `reply` in the following user message's `content`. Inside `reply`, a bare `TextBlockParam` next to the search result would return a validation error; supporting text goes inside the search result's own `content`.